**Glossary for reading a Claude model specification, with Claude Haiku 4.5 and current models as examples**

**Context window.** A size given in tokens. Claude Haiku 4.5 has 200K, or about 150k words. Claude Fable 5.2, Claude Opus 5.6 and Claude Sonnet 5.6 each have 1M.

**Tokens versus words.** The conversion depends on the tokenizer. Claude Opus 4.7 introduced the current one, on which 1M tokens holds around 555k words or 2.5M Unicode characters. Models that came before it fit roughly 750k words into 1M tokens.

**Max output.** The output limit of the synchronous Messages API: 64K tokens on Claude Haiku 4.5, and 128K on Fable 5.2, Opus 5.6 and Sonnet 5.6.

**Input → output.** The kinds of content a model takes and returns. Claude Haiku 4.5 reads text and images and writes text.

**Adaptive thinking.** The model itself decides how much to think, guided by the effort parameter. It is always on for Fable 5.2, Opus 5.6 and Sonnet 5.6.

**Extended thinking.** The manual mode on earlier models, Claude Haiku 4.5 among them, in which the developer sets `budget_tokens`.

**Default effort.** The value the effort parameter takes on the Claude API when none is given: `high` on Fable 5.2, `medium` on Opus 5.6 and Sonnet 5.6.

**Reliable knowledge cutoff.** The date through which a model's knowledge is most extensive and reliable: Feb 2025 for Claude Haiku 4.5, Jun 2026 for Fable 5.2, and Oct 2026 for Opus 5.6 and Sonnet 5.6. It is separate from the training data cutoff, which for Claude Haiku 4.5 is Jul 2025.

**Price / MTok.** Base dollars per million tokens, input then output: $8 / $40 on Fable 5.2, $4 / $20 on Opus 5.6, and $2 / $10 on Sonnet 5.6.